**Giving Claude style guides, reports and specs to draw on**

Templates, brand guidelines, research reports, meeting notes, technical specifications and samples of work worth imitating all help Claude respond with the right background. In a Claude project, such files go into the knowledge base. Look to the right side of the project's main page for an area labeled "Context" or "Files," then use its "Add" or "+" control. PDF, DOCX, CSV, TXT and HTML files are among the types it takes.